Roof photos pile up at a solar installer all week. An interactive quoting assistant already shows each photo to Claude, reuses a long cached instruction block and offers tools for looking up panel sizes. For slow lookups it relies on async tools. The developer wonders how much of this survives a move to cheaper background processing.

Most of it does. The Message Batches API on Claude Platform, which runs Messages API requests asynchronously at 50% of standard prices, supports most Messages API features, including vision, tools and caching. The photos, the cached instructions and the ordinary tool definitions can all go into each batch request's `params`.

Async tools are the exception. A batch request can't use the wait tool, and it can't put `status` on a `tool_result`. Both have to come out of the batch version, as do `stream`, `speed`, `fallbacks` and `max_tokens: 0`.